The Identity providers and Domains pages of the Claude centralized management console (admin.claude.com, beta on Enterprise plans) hold a company's sign-in controls after enrollment. SSO and Require SSO, which govern sign-in for verified domains on Claude and Console, are managed on both pages, and Require SSO is set per domain. Directory sync (SCIM), which provisions users and groups from the identity provider, is on Identity providers. Domains holds domain verification and connector domain restriction, which limits connectors on the company's domains to accounts in its enterprise.